While tidying a shared HTTP client, Lucia, a backend developer at a publishing house on Claude Enterprise, finds a dated header on the call that fetches the company's Plugin collections. She wonders whether it is safe to remove.

The header is `anthropic-beta: ce-plugins-2026-09-01`. On List Plugin Marketplaces, the Plugins API endpoint that lists the marketplaces Plugins live in, this header is accepted but not required. The catch is that a request without it must send `anthropic-version`. Lucia can drop the beta header as long as the version header is present:

```bash
curl https://api.anthropic.com/v1/organizations/plugin_marketplaces \
    -H 'anthropic-version: 2026-10-21' \
    -H "Authorization: Bearer $ANTHROPIC_API_KEY"
```

Leaving the beta header in place is equally valid. With or without it, the Plugins API is restricted to Claude Enterprise organizations and is not offered to those with HIPAA readiness enabled.